**My SQL is pretty rusty, honestly. A colleague said I could just chat with our ClickHouse data using Claude. Is that actually a thing?**

Yes, your colleague has it right. The feature is called ClickHouse Agents, it is built into ClickHouse Cloud (the fully managed analytical database), and Claude powers it. With ClickHouse Agents you query and explore your ClickHouse data through conversation, so you don't write the SQL yourself. You also don't write the orchestration logic, the code that would otherwise coordinate an agent's steps and tool calls. You describe what you want to know, and the agent works out how to get it and brings back the results.